Every morning, Rafael deletes a leftover lock file by hand before his note-indexing tool will start. The tool runs as a local process that Claude Code launches, and its slow cleanup routine never completes when a session ends.

His tool is a stdio MCP server, a Model Context Protocol server on his own machine. When Claude Code disconnects such a server, for example at the end of a session, it signals the process, waits briefly for it to exit, and then forces it to stop. A server that saves state or removes lock files at shutdown should handle its platform's signal and finish within that time.

On macOS and Linux, the first signal is `SIGINT`, with `SIGTERM` after 100 milliseconds and `SIGKILL` 400 milliseconds later. On Windows, stdin closes and the server has 300 milliseconds. Rafael shortens his cleanup to fit.